A teacher who runs an after-school electronics club wants each student to take Anthropic's desk pet for Claude and turn it into something personal. She needs a few starting ideas, and not every student owns the same board.

The CONTRIBUTING.md of anthropics/claude-desktop-buddy tells developers to fork the repository and offers four directions for the fork:

- Swap the M5Stick for a Pi Pico W.
- Replace the ASCII pets with an e-ink panel.
- Put the device in a 3D-printed shell.
- Rip out everything but `ble_bridge.cpp` and the JSON parser.

These range from a new enclosure to a nearly empty starting point. They are possible because the file treats the BLE protocol as the stable surface and the firmware as just one way to honor `REFERENCE.md`. The students' work stays in their forks, since the repository doesn't take ports to other boards or new screens.